**Claude Enterprise: who is allowed to configure our own encryption key?**

*I set this up on Claude Platform as an Organization Admin, so I assumed the same title applies on our Claude Enterprise side.*

The requirement is different there. On Claude Enterprise, customer-managed encryption keys (CMEK) are set up by an Owner or a Primary Owner, and either role works. Organization Admin is the role that Claude Platform asks for.

CMEK lets Anthropic encrypt certain data at rest using a key from your own AWS KMS, Google Cloud KMS, or Azure Key Vault, and Claude Enterprise supports all three. Holding the right role covers the setup itself. Getting CMEK turned on in the first place requires an eligible organization and a request to your Anthropic account team.